**Reasoning from chat A replayed in chat B**

Faulty session keys or a multiplexed store can feed one conversation's block into another on the Claude API. Diffing a request pair will not help, because the block has a different origin; the session keying is what needs fixing. Preserved thinking, which ties a `thinking` block to the conversation before it, reports a short conversation as plain `multiple` / `system_and_tools_changed` and a long one as `foreign_prefix` with kind `unrelated`.